**Tutorial: assembling tools and prompt for a shell-using agent in Python**

You will equip an executor model, the one performing the task, with web search, a shell and Claude's advisor tool, a beta feature (header `advisor-tool-2026-03-01`) for consulting a higher-intelligence model mid-generation in the Messages API.

**Step 1: declare every tool in one array.** Server-side and client-side tools are listed together.

```python
tools = [
    {"type": "web_search_20250305", "name": "web_search", "max_uses": 5},
    {"type": "advisor_20260301", "name": "advisor", "model": "claude-opus-5-6"},
    {
        "name": "run_bash",
        "description": "Run a bash command",
        "input_schema": {
            "type": "object",
            "properties": {"command": {"type": "string"}},
        },
    },
]
```

The first entry caps searches at five, the second names Claude Opus 5.6 as advisor, and the third is a custom tool accepting a `command` string. Searching, consulting and calling `run_bash` can all occur in one turn, and the advisor's plan can inform which tool the executor picks next.

**Step 2: open the system prompt with Anthropic's two suggested coding blocks.** The timing block goes first and the advice-handling block follows immediately. No other sentence about the advisor should precede them. They aim for consistent timing and around two to three calls per task.

**Step 3: know what the second block says about evidence.** Shell output will sometimes seem to disagree with the advisor. The block begins:

```text
Give the advice serious weight. If you follow a step and it fails empirically, or you have primary-source evidence that contradicts a specific claim (the file says X, the paper states Y), adapt. A passing self-test is not evidence the advice is wrong — it's evidence your test doesn't check what the advice is checking.
```

A recommended step that fails under `run_bash` justifies adapting. A passing run of the executor's own test does not justify ignoring the advice.